**Loading the whole plugin when skills folders are blocked**

If your administrator's managed settings make Claude Code skip plugin folders in `~/.claude/skills/` or `.claude/skills/`, two routes bring the complete plugin back. You can publish it in a marketplace that your organization permits and install it from that marketplace. When one session is all you need, pass the folder's path at launch from your shell, provided the administrator hasn't disabled this option as well. The flag for that is `--plugin-dir`:

```bash
claude --plugin-dir <folder-path>
```